**How can something be "found" when the list is empty? My Inference hooks server received `{"type": "found", "labels": []}`, and I'd have expected `not_applicable`.**

Those two values mean different things. Both belong to `sensitivity_labels` in a file frame, the request sent to your AI security server for a checked upload.

`found` with an empty `labels` list means Anthropic found no Microsoft Purview label in the file. `not_applicable` means Anthropic doesn't read labels from that kind of file at all, such as an image or a text file.

A `found` list holds anywhere from 0 to 16 labels, in no set order, so check every entry instead of relying on position. File checks are in beta, and Inference hooks are available only to Claude Enterprise organizations.